**We set `egressProxyUrl` for Claude Desktop on 3P. When the app fetches from or pushes to our Git host for a local Code session, does that go through the proxy as well?**

Yes, in Claude Desktop 20.24353.0 or later. Git fetches and pushes over HTTP or HTTPS that the app itself makes for local Code sessions use the pinned key, which is the managed configuration key `egressProxyUrl` or `egressProxyPacUrl`, whenever one is set. One thing can override it: Claude Code managed settings take precedence over the pinned key for this traffic. If the app's Git requests arrive at a proxy other than the one you pinned, check the installed Claude Desktop version and any Claude Code managed settings you've deployed.